# How to upload a plugin file to Claude

These steps add a plugin that you have as a file, such as one a colleague sent you, in claude.ai or the Claude desktop app. A plugin is a package of skills, MCP connectors, and commands and agents.

**Decide whether you trust the sender.** Anthropic runs automated validation and a security scan on every version of the plugins listed in its directory. An uploaded plugin gets neither check, so upload only from sources you trust.

**Check the archive.** Claude accepts a `.zip` or `.plugin` file. You can zip the plugin folder or just its contents, provided the archive holds one `.claude-plugin/plugin.json`. Both of these paths inside the archive work:

```text
my-plugin/.claude-plugin/plugin.json    (folder zipped)
.claude-plugin/plugin.json              (contents zipped)
```

**Upload it.**

1. Open claude.ai/customize/plugins. You can also select **Plugins** in the sidebar, or **Customize** and then **Plugins** if your sidebar shows **Customize**. Another route is **Settings > Plugins**, where **Find and add more plugins** is at the bottom; with no plugins yet, select the **Plugins** link there.
2. Select **Add** (or **New**), then **Upload plugin**. On Team and Enterprise plans, an Owner decides whether members can add their own plugins, so ask an Owner if **Upload plugin** isn't in the menu.
3. Choose the file and select **Upload**.

The plugin then appears in your list of plugins at claude.ai/customize/plugins/yours.

**Look for a local connector.** This kind of connector runs a program on a machine, such as your computer or one in the cloud, instead of reaching a service over the internet. The plugin's page labels it **Runs in each session** or lists it separately from the other connectors.